Inadequate Hebrew language support was one of the problems that the cloud security company Wiz could not fix while it depended on an open-source Python library for PDF parsing. Direct patches became possible once its Data Security Posture Management team owned the parsing code in full, which it had never done before. One codebase replaced several fragmented implementations and behaves consistently in CLI tools, cloud buckets, and virtual machines. Anthropic's customer story credits these changes to the migration of pypdf to Go with Claude Code.